**Keeping signup-free onboarding after switching issuers**

Amara administers identity for a furniture retailer. The developers' prototype connector let Claude sign shoppers in with no prior app registration, and she is moving it to the company's production token issuer. She wants that convenience to survive.

The prototype relied on a Client ID Metadata Document (CIMD), where Claude's `client_id` is an HTTPS URL that the authorization server fetches for registration details. An authorization server announces CIMD support in its RFC 8414 metadata, served at the RFC 8414 well-known path. For the issuer in Anthropic's lazy-authentication example, that path is `/.well-known/oauth-authorization-server`. Claude fetches this document after reading `authorization_servers`.

For registration-free onboarding of Claude clients, the real issuer's metadata has to keep `client_id_metadata_document_supported: true`. Amara should also check for `"none"` in `token_endpoint_auth_methods_supported`, because Claude normally selects CIMD only when both values are present.